**Where to ask about the BAA or the unified HIPAA configuration**

Unsure how your Business Associate Agreement applies, what the Implementation Guide for HIPAA Entities means, or how the unified HIPAA configuration on a Claude Enterprise plan works? Leave all protected health information out of any support request you write. The place to send the question is your Anthropic account team, or the support team if your organization has no account team.